**Member names and emails for one organization, oldest first?**

*I need a roster ordered by when people joined. Do I sort it myself?*

No sorting is needed. The Compliance API's List organization users endpoint returns one organization's users sorted by join date ascending, each with `id`, `full_name`, `email`, `organization_role`, and `created_at`:

```bash
curl --fail-with-body -sS -G \
  "https://api.anthropic.com/v1/compliance/organizations/91012d09-e48b-438e-a489-1bebfd8fa6f9/users" \
  -H "x-api-key: $ANTHROPIC_COMPLIANCE_ACCESS_KEY" \
  -H "anthropic-version: 2026-10-21" \
  --data-urlencode "limit=500"
```

The path is `GET /v1/compliance/organizations/{org_uuid}/users`, with `limit` and `page` query parameters. It requires `read:compliance_user_data`, not `read:compliance_org_data`, and returns 403 Forbidden without it. Create a Compliance Access Key meant for directory enumeration with both scopes.